**Rows written under an earlier format**

A systems administrator at a factory is planning ahead. If the layout of stored defect entries changes one day, he wants to know what the dashboard will do with entries saved in the earlier layout.

The claude-for-manufacturing plugin's quality register record contract, at contract version 1, covers this case. Every row carries a required integer field stating its version:

```yaml
contract_version: 1
```

When a row's `contract_version` is older, the Quality Register page reads the fields it knows and treats the rest as absent. The contract attributes this behavior to the contracts README, the file holding the rules that govern every handoff contract in the plugin. The administrator can expect an older row to be read for its known fields, with anything else handled as missing.